A software trainer teaches spreadsheet workshops through a call embedded in her course site. Attendees keep asking where the exercise instructions are, and she would like one clickable control among the meeting's own buttons that brings them up.

The Zoom Meeting SDK's Component View, which embeds a meeting in a page element, allows custom toolbar buttons. As shown in the Embed Meetings guide of the Zoom plugin in Anthropic's knowledge-work-plugins repository, they go in `customize.toolbar.buttons`, an array of objects that each have `text`, `className` and an `onClick` handler.

```javascript
await client.init({
  zoomAppRoot: document.getElementById('meetingSDKElement'),
  customize: {
    toolbar: {
      buttons: [
        {
          text: 'Info',
          className: 'info-btn',
          onClick: () => showInfo()
        }
      ]
    }
  }
});
```

This adds an "Info" button whose click handler calls `showInfo()`. A second button would be another object in the same array.